Code samples extracted from past sessions keep failing to compile at a drone-mapping startup. The developer pulls them from Claude Enterprise transcripts through the Compliance API, and the longest files all end abruptly at about the same size.

That size is the default cap on tool activity. In a session transcript, each `tool_use` input (what Claude passed to a tool) is truncated to 10,000 bytes, and so is each `text` entry in a `tool_result` (what the tool sent back). A large file written through a tool call hits the first limit, and a large file read back hits the second.

A higher ceiling, up to about 1 MiB for each input or entry, is available on request. The rule is identical for local sessions on users' machines and remote sessions in the cloud.